A computer science student named Tunde wants to try Claude in a weekend project that reviews his homework code. His budget is tight, and he wonders whether he must pay before he can find out if his script even runs.

He can begin testing without doing so. New Claude Platform accounts get a small amount of free credit to test the Claude API. Tunde picks up an API key at platform.claude.com and spends that starting credit on his first requests. The free amount is small and is meant for testing. If the project grows and he uses it up, he adds credit in the same place he got the key: the Claude Console at platform.claude.com.